**`beta_max_resumes` and `beta_resume_if` (Anthropic SDK for Rust)**

`beta_max_resumes` and `beta_resume_if` were added to the client in version 0.5.0 of the Anthropic SDK for Rust, dated 2026-12-22. Their purpose is to resume a turn that stops early. On the streaming side, 0.5.0 also changed the beta accumulator so that it builds `incomplete_content`. All of these names belong to the SDK's beta surface.